# What the SDK thread helper does, and where its job ends

The Claude SDKs wrap message threads, a Messages API beta, in a helper object. A thread lets the server remember a conversation briefly so that follow-up requests stay small. The helper adds the `message-threads-2026-08-12` header, creates the thread on the first turn, keeps the full conversation in memory, and replays it once on `thread_not_found`, `thread_already_continued` or `thread_continue_in_flight`. Its behavior is identical across Python, TypeScript, C#, Go, Java, PHP and Ruby. Besides sending a turn, it can stream one, and it provides `append`, `update`, `fork`, `params`, structured output and a tool runner on the thread.

Three duties remain with the application.

**Finishing streams.** A streamed turn has to be read to its end or closed. Doing so frees the thread for the next turn. Code that stops reading early, for instance because a user pressed a stop button, should close the stream before sending anything else.

**Recovering from a dropped stream.** The automatic replay covers the three error codes above, but the helper does not retry a stream that breaks partway. To re-send the interrupted turn, the application calls the helper's send method with no messages.

**Changing the prompt or tools.** After the thread has its first response, the helper rejects any turn that alters `system` or `tools`. The application can start a new thread from the helper's `params`, or it can `fork` the thread and `update` the fork before the fork's first turn. Either way, the entire conversation goes out in a new create request. On models such as Claude Sonnet 5.6, that change also invalidates earlier `thinking` and `redacted_thinking` blocks and can return a 400 unless they are left out.